After a seasonal shutdown, a ski-rental booking app needs its switched-off Claude keys working again. The developer's script calls the Admin API to re-enable them and gets a 403, first with a Console Admin API key, then with a personal key.

Trying another kind of key won't help. Enabling a key is a sensitive action, a request that can change access, weaken protections, or move data. In a Claude Console organization, no type of API key can perform sensitive actions by default. The request should carry an access token with the `org:admin` scope, which is short-lived and so limits the harm of a leak.

```
POST https://api.anthropic.com/v1/organizations/api_keys/{api_key_id}/enable
```

The 403 carries `api_key_sensitive_actions_disabled` in `error.details.error_code`. The developer should also unset `ANTHROPIC_API_KEY`, because the SDK and the `ant` CLI send the key when both credentials are set.